**Annotated Listing: Reading a C# Streaming Program for the Claude API, Top to Bottom**

The program below asks `claude-opus-5-6` for a haiku, prints it as it arrives and keeps the whole reply. The variable `client` is an SDK client that already exists.

```csharp
using Anthropic;
using Anthropic.Helpers;
using Anthropic.Models.Messages;

var parameters = new MessageCreateParams
{
    Model = "claude-opus-5-6",
    MaxTokens = 64000,
    Messages = [new UserMessageParam { Content = "Write a haiku" }]
};

var aggregator = new MessageContentAggregator();
await foreach (RawMessageStreamEvent streamEvent in client.Messages.CreateStreaming(parameters).CollectAsync(aggregator))
{
    if (streamEvent.TryPickContentBlockDelta(out var delta) &&
        delta.Delta.TryPickText(out var text))
    {
        Console.Write(text.Text);
    }
}
Message message = aggregator.Message();
```

**The directives.** Three namespaces open the file: `Anthropic`, `Anthropic.Helpers` and `Anthropic.Models.Messages`.

**The request.** `CreateStreaming` accepts a `MessageCreateParams` object. This one names the model, sets `MaxTokens` to 64000 and holds a single `UserMessageParam` whose `Content` is the prompt.

**The loop header.** An aggregator is an object that collects stream events. `CollectAsync(aggregator)` attaches it to the pass that the loop is making, so printing and collecting share one request.

**The condition.** Text is reached in two steps. `TryPickContentBlockDelta` selects events that are content block deltas, and `TryPickText`, called on `delta.Delta`, selects the deltas that carry text. Only when both succeed does the body run, and the string itself is `text.Text`.

**The last line.** `aggregator.Message()` comes after the loop and yields the final `Message`. Replacing it with a call to `.Aggregate()` would start another pass over a stream, and each pass sends a new request.